**`BetaBrowserNavigateInput` and other member input types**

`BetaBrowserNavigateInput` is one of the typed input objects in the beta browser toolset of Anthropic's Python and TypeScript SDKs. In a custom driver, which is a subclass of `BetaAbstractBrowserToolset20260801`, every member (a browser action Claude can call) is passed two things: the call context and its input as a typed object like this one. Python exports the input types from `anthropic.types.beta`, and TypeScript exports them from `@anthropic-ai/sdk/resources/beta`.

```python
from anthropic.types.beta import BetaBrowserNavigateInput
```